**One of our developers says our inspection hook stopped a Claude Code request. How can I confirm it really got blocked, and where it came from?**

Look for an `inference_hooks_request_denied` activity in the Compliance API feed (`GET /v1/compliance/activities`). It means that Inference hooks inspection denied the request and the request was blocked. The optional `surface` field names the product surface the request came from, such as `"claude-code"` or `"claude-ai"`. When available, `conversation_id` points to the conversation the denied request belonged to. Read `surface` before interpreting that ID, because its format depends on the surface, and expect that it may be missing or null.

```
GET /v1/compliance/activities?activity_types[]=inference_hooks_request_denied
```